Mei considers herself careful. Before releasing a recipe assistant built on Claude, she tried its prompt five times, noticed trouble with an empty ingredient list and with metric units, and adjusted the wording for both. She wonders whether that is enough.

Testing a Claude prompt a few times and tweaking it for a corner case or two is better than testing it once. It still leaves a gap, because users will often do very unexpected things that the developer has not considered. Mei's fixes cover only the two cases that she happened to find.

A stronger path is prompt evaluation, or automated testing that measures how well a prompt works. Mei can run the recipe prompt through an evaluation pipeline, score it over varied inputs and iterate on the data. This costs more effort upfront and gives much more confidence.